A freelancer is preparing a Linux machine for an app that handles sound from Zoom meetings, and she wants to know whether a settings file for audio belongs in the setup. The Linux reference for the Zoom Meeting SDK, in the partner-built Zoom plugin (anthropics/knowledge-work-plugins), creates one at `~/.config/zoomus.conf`. It holds a `[General]` section containing `system.audio.type=default`.

The reference writes this file in two places. Its Ubuntu Dockerfile does so while the image is built:

```dockerfile
RUN mkdir -p ~/.config && \
    echo "[General]" > ~/.config/zoomus.conf && \
    echo "system.audio.type=default" >> ~/.config/zoomus.conf
```

Its headless PulseAudio script, `setup-pulseaudio.sh`, writes the same content after creating virtual audio devices:

```bash
mkdir -p ~/.config
cat > ~/.config/zoomus.conf << EOF
[General]
system.audio.type=default
EOF
```

Either route leaves her with the same two-line file.